A newsroom's archive-tagging pipeline can call Claude Fable 5 through several providers, and the operations lead is filling in a chart of who holds the stored article text on each route.

Claude Fable 5 is a Covered Model, a model that requires 30-day data retention unless the organization qualifies to use it with zero data retention. That requirement applies wherever Covered Models are offered. What changes between platforms is where the retained data sits:

| Route | Retained data |
|---|---|
| Claude API, including Claude Platform on AWS | Handled by Anthropic |
| Amazon Bedrock | Stays within the cloud provider's environment |
| Google Cloud's Agent Platform | Stays within the cloud provider's environment |

Claude Platform on AWS and Amazon Bedrock land in different rows. For Amazon Bedrock and Google Cloud's Agent Platform, the steps to enable retention are in each platform's own documentation.